**Checking an export's extension before calling `app.downloadFile`**

Before adding an export to an MCP App, the interactive UI that an MCP server shows in Claude, a developer should look at how the file's name ends, because Claude refuses some extensions. Names like `tool.jar`, `installer.dmg`, or `start.lnk` won't be saved through `app.downloadFile` from `@modelcontextprotocol/ext-apps` (version 1.1.2 or later). Each of them matches Claude's blocked list, whose entries include `.jar`, `.dmg`, `.lnk`, `.exe`, `.bat`, and `.js`. Passing that check against six extensions isn't a guarantee, since these are only named members of the list.